# Worked example: sharing a chat artifact from a project on a Claude Team plan

Priya works on a Claude Team plan. In a chat inside a project called Spring Launch, she attached a planning spreadsheet and had Claude build a schedule as an artifact. It is a legacy artifact, one made in a chat, so her sharing option is "Share & copy link." The rules below are the same on Enterprise plans.

**Reviewing the chat.** Priya first checks what she attached. Viewers of a shared chat artifact can also reach the files and attachments in its chat, so the spreadsheet will be available to them along with the schedule. She finds nothing sensitive in it, then clicks "Share" and "Share & copy link."

**Marco, a colleague with access to Spring Launch.** He is signed in with his Team account, and the link opens.

**Lena, a colleague without access to Spring Launch.** She is also signed in with her Team account, but she can't open the schedule. Since the artifact was made in a project, she needs access to that project too.

**Tom, a freelance designer outside the organization.** The link doesn't open for him. Priya knows that her organization has External sharing turned on, which is the setting that allows "Anyone with the link" sharing. That setting makes no difference here: links made with "Share & copy link" never open for people outside the organization.

**After the launch.** Priya no longer wants the schedule shared. She opens the artifact, clicks "Share" in its upper right corner, and chooses "Unshare" in the Artifact shared modal.